In VS Code or the Code tab of the Desktop app, Claude Code can pause for a decision before committing and pushing your change. That pause is the card shown by `/ship`. To get the commit, the push, the new pull request, and then Claude's review, select **Allow**. To stop with no review at all, select **Deny**; this leaves any watch already running on a pull request in place. The card doesn't always appear: with a public repository or with sandboxing on, for example, `/ship` shows none and doesn't make its own commit or push.